An entry in `configs` changes the default state of one member tool in the Claude API's computer toolset, the current form of computer use. Member tools are the separate desktop actions, such as `screenshot` or `left_click`. There are 17, and all start enabled when `configs` is absent, `zoom` included. This declaration disables `zoom`:

```json
{
  "type": "computer_toolset_20260801",
  "configs": {"zoom": {"enabled": false}}
}
```